The Livestorm plugin for Claude, according to its Claude marketplace listing, covers several day-to-day webinar tasks. A user can create events and update existing ones, register participants and segment them into groups, and monitor engagement. All of this is done from Claude, so the user describes the task in conversation and the plugin carries it out in Livestorm.